**Claude refused a turn in my message thread. Can I just send a nicer follow-up and keep going?**

Don't continue that thread. With message threads on the Claude API (beta header `message-threads-2026-08-12`), the server keeps your conversation and each continue request sends only new messages. When a response comes back with `stop_reason: "refusal"`, the API may already be holding the refused turn, and a continue request has no way to remove it.

Send a new create request (`"thread": {"type": "create"}`) with your conversation, `system` and `tools`, and either drop or rephrase the turn that caused the refusal. The SDK thread helper handles the restart for you: it discards the refused turn, and its next turn opens a new thread.